An IT engineer at a furniture retailer connects Claude Enterprise to an internal inventory server through an MCP tunnel. She has fixed a mistyped domain in her configuration and now wonders which rollout steps apply to her.

For a Claude Enterprise MCP tunnel, deploying a corrected domain or ID depends on where the server certificate came from. If you supplied your own server certificate, you check it against the correct domain, renew it if needed and apply the change. If the tunnel's setup component issues the certificate, you remove the stored domain and run setup again. She follows only the path that matches her certificate, then tests the tunnel with a tool call.

For a research preview tunnel (its claude.ai page shows a **Beta** badge or **Beta token**, or lacks a **Connect tokens** section), these paths apply only on release 3.0.0 or later.